The same model, left with no token-spending level, may run at one level through the Claude Messages API and at another in Claude Managed Agents, since the two products' defaults differ for some models. Choosing the level yourself means knowing where each product looks for it. For an agent, put `effort` on its model object, or in the model override of a session. For a direct Messages API call, the request field to fill in is `output_config.effort`.